**The `prompt-audit` subcommand**

`prompt-audit` is a subcommand of the `claude-api` skill. It is meant for instructions, skills and tool descriptions that were written for older models, and in Claude API latency work it is one way of trimming input. Its result is not always shorter: for an under-described tool, it can lengthen the description. The diff it produces, meaning its set of edits, therefore has to be timed like any other latency change.